`/matter-update`, a skill in Anthropic's litigation-legal plugin, accepts `no change` as a valid reply to its materiality check, which asks whether a logged event alters a matter's `materiality` value. The reply must be explicit and cannot be implied by silence. The skill captures the outcome in the matter's history entry in two lines, the second holding a single sentence of reasoning:

```markdown
**Materiality check:** [no change / changed from X to Y]
**Reasoning:** [one sentence]
```